Before sending an undocumented parameter to the Claude API from Go, find out which part of the HTTP request should carry it. The Anthropic Go SDK has one request option for each place. A parameter meant for the query string goes through `option.WithQuery()`. One meant for the JSON body goes through `option.WithJSONSet()`, which takes a path in sjson syntax and a value:

```go
option.WithJSONSet("some.json.path", map[string]string{"my": "object"})
```